**`/<prefix>:<skill-name>` for skills from an added directory**

`/<prefix>:<skill-name>` is how Claude Code v2.1.309 or later runs a skill from a directory added with `--add-dir` or `/add-dir` when its folder name clashes. A clash means the same name exists as an enterprise, personal, or project skill, or in a directory added earlier. The `/` menu lists the skill under this prefixed name. With `--add-dir ../cli` and a `verify` skill both in your project and in `../cli`:

```
/verify       # your project's skill
/cli:verify   # the skill from ../cli
```